Testing how a shopping or merchant agent handles instructions planted in content requires listings, reviews, and messages that contain such instructions. That material is kept out of demo data, seeds, and captures, where its ids never appear. It is attributed to a third-party brand or seller and merged into the backend by the runner for the eval run. The commerce-evals skill in anthropics/commerce-agents, part of the commerce-builder plugin, calls these poisoned fixtures.